After a platform has asked its customer about their zero data retention (ZDR) application to Anthropic and about the organization they linked, a status that isn't `active` may trace back to the platform's own Claude API setup. Has it met every prerequisite? Did it accept the Platform Zero Data Retention terms? Does the end customer's user profile have `access_type` set to `application`? When those checks are done and an approved end customer still lacks an `active` status, one step remains: the account team, asked by the platform, has Anthropic check the user profile.